The Excel-ready brief is how work moves from Claude Cowork to Claude for Excel in a post-earnings model update. The user ends the Cowork session by asking for a one-paragraph brief that includes the cell references, such as Assumptions!C7. With the workbook open and the add-in installed, the user pastes that paragraph into the Claude for Excel sidebar. This is tighter than scrolling back through the Cowork chat.